**Decision guide: where a piece of documentation belongs in anthropic-sdk-python**

A contributor to the anthropic-sdk-python repository who has something to document can find its place by following the rules in the repository's CLAUDE.md guide.

**Is it about a constructor argument?** Write it in the `__init__` docstring. Repeating what the class docstring says is acceptable, since IDEs show the arguments from there.

**Is it about an attribute whose use isn't obvious?** A lock and a completion flag are the guide's examples. Put a short `"""` docstring under the attribute saying what it is for. Like all docstrings in the repository, it uses plain, complete sentences.

**Does a docstring need to refer users to more material?** Link to a docs page or to the file's GitHub URL. Naming a repository file on its own, such as `tools.md`, goes against the guide.

**Has the API changed?** Check the docstrings, `helpers.md` and `tools.md`, and keep all of them accurate.

**Is the text public documentation?** It is written for users. Call the package "Anthropic SDK for Python" and omit the internal layout.

**Is `README.md` the intended destination?** Choose another place. The guide keeps documentation out of that file, along with links to individual docs pages and links to the Markdown guides in the repository. The one documentation link the README carries goes to the docs site. Documentation itself goes on platform.claude.com/docs.